**Q: Since Haloo covers global registries, one search should clear my brand worldwide. Is that correct?**

That is mistaken. Each Haloo Trademark Clearance search covers one mark in one jurisdiction. Haloo's listing in the Claude marketplace does say that it scans records across live global trademark registries, but global clearance still runs as separate jurisdiction-by-jurisdiction searches. If you want one brand name cleared in three jurisdictions, that takes three searches. The one-mark limit works the same way: two candidate names in the same jurisdiction need a search each. Plan the work as one search for every combination of mark and jurisdiction.